**Incident review: a quarterly report published with two openings**

*What readers saw.* An internal reporting tool calls `claude-sonnet-5-5` on the Claude API with Resumable Messages (beta, header `resumption-2026-10-08`) enabled. One generated report went out with its first half printed twice.

*Sequence.* The model wrote roughly half of the report and stopped with `refusal`. Because `stop_details.resumption` had the type `available_on_other_model`, the tool resent the request within 5 minutes with `resumption.token` set, `fallbacks` left out, a `model` that a fallback credit retry allows, and every complete block of the turn at the end of `messages`. The response opened with a `fallback` block, and the report then began from the top.

*Cause.* The team had assumed that the second model would read the half-finished report and carry on. Text from refused output reaches the model that takes over only when a tool result comes after it. Nothing of that kind followed the partial report, so the second model never saw it and started the text again after the `fallback` block. Our renderer joined both copies.

*Rejected fix.* One proposal was to delete the first copy from the stored conversation. That breaks the rule for later requests: every complete block goes back to the Claude API exactly as it was received, and the superseded half-report is among those blocks.

*Adopted fix.* The renderer now hides the earlier copy of any restarted text, and `messages` retains it. Text that did have a tool result after it stays on screen, since that text was visible to the second model. An incomplete block from the refused response is also taken off the display, because the second model never sees it.